**Q: We scaled up and our Claude API token costs are no longer sustainable. I assume the answer is a smaller model, or dropping some of our AI features. Which should go first?**

Neither, according to the Claude Cookbook guide "Cost Optimization on the Claude API." It argues that downgrading your models or shrinking the scope of your AI use cases isn't the defensible solution. Successful teams instead optimize the architecture surrounding the model, with levers such as prompt caching, input token management, agent-loop efficiency, output token management and the Batch API. The target is the Pareto frontier of intelligence and cost. In practice, you keep your intelligence ceiling and recover the dollars that aren't driving any material gains in product performance. Model selection does appear on the checklist, but it comes last.